**Knowing whether reasoning was stripped from exported text**

During export through the Get chat messages endpoint, the Claude Compliance API may remove from a text block whatever sat inside the assistant's internal-reasoning tags, or just the tag markup. Every such removal is signaled, so a false value means nothing of this kind was taken out of `text`. Human messages never show true. The field that reports this is `thinking_redacted`.